Plugins in Claude Cowork can be managed in four ways on Team and Enterprise plans. An owner can require them, install them by default, make them available, or hide them. These plugin options are among the controls over what members can do in organizations where Chat and Cowork still appear as separate options.